**Isn't a "hard" budget supposed to be hard? My Managed Agents session stopped with `budget_reached`, but its reported cost is higher than the limit I set.**

A small overshoot is expected and is not a billing error. Claude Managed Agents (beta) enforces the cap between model requests, never in the middle of one. The request that crossed the cap was admitted while the session was still under it, and it completed before the pause.

On a session paused at `budget_reached`, `usage.list_cost` (the consumed cost at public list rates) therefore reads at or a fraction past `max_list_cost` (the cap). A session capped at `"50"`, which is 50 cents, can pause with a `list_cost` of `"53"`. Size the cap with that margin in mind, and write alerts so they don't treat the cap as an exact stopping point.